`examples/meeting-lifecycle.md` is the meeting example in `build-zoom-rest-api-app`, the Zoom REST API reference skill of the partner-built Zoom plugin in Anthropic's knowledge-work-plugins repository. It follows a Zoom meeting through the Create → Update → Start → End → Delete flow. The file offers full CRUD (create, read, update, delete) examples in curl and in Node.js, along with webhook event integration. It is step four, "Create your first meeting", of the skill's Quick Start Path.